You get two brief chances to stop Claude Code from committing and pushing in your name from a terminal: one ahead of the commit and one ahead of the push. Each lasts only a few seconds, after which the command proceeds on its own unless you have pressed `Esc`. The signal is a line describing the coming step and ending in `(esc to cancel)`, printed by the `/ship` pull request command.